**Combining interview responses with account data**

*I run surveys for a living, so I know the interesting analysis often comes from joining responses to account information. If Anthropic does that with my Anthropic Interviewer session from December 2025, how is my identity handled?*

Any such analysis is done in an anonymized manner. For sessions completed in December 2025 in Anthropic Interviewer, the research survey tool on Claude Free, Pro and Max, Anthropic may analyze responses in conjunction with identifiable account information. If it does, it uses aggregation or a similar privacy-preserving technique. Aggregation is given as an example of the method, so it is not the only technique Anthropic might apply, but the commitment to anonymized analysis holds either way.